No Fable model at all is listed on Microsoft Foundry (hosted on Azure) for conversations that combine a summary with unchanged recent turns. Plain Amazon Bedrock lists two, Claude Fable 5.1 and Fable 5. All three, Fable 5.2 included, are on the lists of the Claude API, Amazon Bedrock (bedrock-runtime), Claude Platform on AWS, Google Cloud (Google managed) and Microsoft Foundry (hosted on Anthropic). These are the Fable entries for keep-tail compaction, which is in beta on the Messages API.